Most of Mei's bioinformatics work happens on a lab server that she reaches over SSH, and she runs Claude Code there next to her data. She would like to describe her pipeline changes out loud, as she does when working directly on her laptop.

The feature she uses on the laptop is voice dictation, which transcribes speech into the Claude Code prompt. One of its requirements is a local microphone, and for that reason it does not work in SSH sessions. Cloud sessions are ruled out in the same way.

When Mei wants to speak, she runs the Claude Code CLI on the laptop itself, authenticated with a Claude.ai account, and enables dictation with `/voice`. In her SSH sessions on the lab server, she types her prompts.